On the wiki for a chess-lesson generator, a page titled "What we call" has a data-handling note beside only one URL path. The developer updating it wonders whether the other paths behind the lesson-writing agent follow different rules, and has left their cells blank.

The generator uses Claude Managed Agents, whose API is in beta. Its data-handling terms list three applicable endpoints:

- `/v1/agents`
- `/v1/sessions`
- `/v1/environments`

All three cells get the same text. The endpoints are not eligible for HIPAA, a status that holds for all Managed Agents sub-features. They are also not eligible for zero data retention (ZDR), with one exception: self-hosted Managed Agents under Legacy ZDR is ZDR eligible. The note can add that sessions are stateful resources and that their transcripts persist until the developer deletes them.